**My Go service restarted and lost track of what it had attached to a Claude Managed Agents session. I only stored the session ID. Can I recover the list?**

The session ID is enough. A session's attachments are called resources, and the Anthropic Go SDK lists them through the beta method `client.Beta.Sessions.Resources.List`, which takes the session ID and an empty params struct. The entries arrive in the `Data` slice of the result, each with an `ID` and a `Type`.

```go
listed, err := client.Beta.Sessions.Resources.List(ctx, session.ID, anthropic.BetaSessionResourceListParams{})
if err != nil {
    panic(err)
}
for _, entry := range listed.Data {
    fmt.Println(entry.ID, entry.Type)
}
```

Substitute your stored session ID for `session.ID`. Ranging over `listed.Data` prints one line per resource currently attached.